Merging semantic search results with BM25 (Best Match 25) lexical search results is the step that joins two independently working systems into a hybrid approach. For a RAG (retrieval-augmented generation) pipeline, the merge supplies the semantic understanding of embeddings along with the precision of keyword matching. The Claude Academy course "Claude with Amazon Bedrock" describes the outcome as a more robust search experience.